**Telling apart two nearly touching chart lines**

Asking which of two lines is higher becomes unanswerable from the full view when the gap is about 8 pixels. That distance is far smaller than the 28×28-pixel patch in which Claude perceives an image, so the ordering is lost at that granularity, and prompting does not recover it. Enlarging the area until the lines visibly separate is the remedy. The Claude Cookbook's zoom tool provides it by returning a magnified crop of the original, the same mechanism that makes small text legible.